**Q: How does initiating-coverage estimate cost of debt, particularly for a private company?**

A: Under Task 3 (Valuation Analysis) of the initiating-coverage skill, in Anthropic's anthropics/financial-services repository, cost of debt is the current borrowing rate or the implied yield on bonds. For private companies, it is the risk-free rate plus a credit spread based on rating. The after-tax cost of debt is the pre-tax cost multiplied by one minus the tax rate. The skill illustrates this with a 6.5% pre-tax cost and a 25% tax rate:

```
Cost of Debt (pre-tax) = 6.5%
Cost of Debt (after-tax) = 6.5% × (1 - 25% tax rate) = 4.875%
```